**Sandboxed Bash command can't reach the Claude Code inbox socket**

*I turned on the sandbox, and now my Bash command can't post to its own session's socket. I thought `crossSessionInbound` controlled that?*

`crossSessionInbound` decides what Claude Code does with a message that arrives: accept, hold or refuse it. Whether a sandboxed Bash command can reach the session's inbox socket in the first place is a separate matter, governed by the sandbox's Unix-socket settings.

The two to look at are `sandbox.network.allowAllUnixSockets` and `sandbox.network.allowUnixSockets`. They control access to the inbox socket, the local endpoint for cross-session messages, from inside the sandbox. Reaching the socket is a prerequisite, and once the message arrives it still goes through the session's inbound controls.